**Q: I've been comparing shopping plugins in the Claude marketplace. Shipt only shows two tools, correct?**

Yes. Under its Tools heading, the Shipt plugin's listing in the Claude marketplace names exactly two: Browse and Shop. The listing gives only their names and does not describe each tool separately. What it does describe is the plugin as a whole: Shipt helps users find available grocery retailers, browse products, build and edit a private cart, and continue checkout in the Shipt shopping experience through Claude. For your comparison, record Browse and Shop as the two tools that Shipt lists.